**Q: We've done plenty of quality tuning against our eval. Now the goal is making our Claude app cheaper per request. Is there an order to try things in?**

There is, when cutting cost is the goal of the eval hill-climb itself and not just a ceiling on what the loop may spend. The `/claude-api hillclimb` workflow narrows its loop to the cost objective and searches the levers in this order:

1. Caching health
2. Prompt audit
3. A model × effort staircase walk
4. Prompt climb on the frozen model
5. A down-left re-probe
6. A registered joint confirm

This variant also uses pre-registered adoption gates and cost-specific stopping rules. Your headline quality metric is held within noise of the baseline while cost comes down.